**Availability of GitHub access in Claude Managed Agents**

GitHub access is the Claude Managed Agents feature that mounts GitHub repositories in a session sandbox and connects the agent to the GitHub MCP server for pull requests. Its status is beta on every model. Three platforms offer it: the Claude API, Claude Platform on AWS, and Claude Models on Google Cloud (Anthropic managed).